**Giving declined batch items a second attempt on a different model**

Imagine a team that summarizes a large set of articles through a batch on Claude Platform and finds that the model declined a few of them. To get those items attempted again, the team picks the refused requests out of the batch's results and builds a new batch from them, this time directed at another model. Fallback here takes two batches: the original one and a follow-up for the refusals. Claude Platform's example of this approach is titled "Retrying refused batch requests".